**Q: What was the build process for Wrench Board? I'm most interested in how the work was split between agents.**

Alexis Chapellier started by prototyping Wrench Board, his electronics repair diagnostic tool for the Built with Opus 4.7 hackathon, in Claude Design. He separated the app's responsibilities into four parts: design, schematic ingestion, boardview and diagnostic agent. For each part he produced first a spec and then a plan. Execution happened in Claude Code's multi-agent mode. There he benchmarked at every step by running five or six agents in parallel during debugging, with one dedicated agent per domain.